When a Claude Managed Agents session runs on Claude Platform on AWS, it accrues charges for tokens and for session runtime, and those charges are then converted into a billing unit at the standard rate. The same unit is used to bill usage on Claude Models on Google Cloud (Anthropic managed). On both platforms, the unit is called the Claude Consumption Unit.